**`archived_at`, timestamps, `metadata` and `scope` on a new environment**

In the example response from the Claude API's beta Create Environment endpoint (`POST /v1/environments`), `archived_at` is `null` because the environment is not archived, and `created_at` and `updated_at` hold the same RFC 3339 value. The request included neither `metadata` nor `scope`, yet the response shows an empty `metadata` object and a `scope` of `"organization"`. An unspecified scope defaults according to organization type.

```json
{
  "archived_at": null,
  "created_at": "2026-03-15T10:00:00Z",
  "metadata": {},
  "updated_at": "2026-03-15T10:00:00Z",
  "scope": "organization"
}
```